A developer at a hosting firm wants her agent to download test data from a server that has only an IPv6 address. The command fails from inside the agent's pod, and she searches the settings for a switch to turn IPv6 on.

There is none. The `cma-sandboxes` Helm chart, which runs self-hosted Claude Managed Agents sandboxes on Kubernetes, closes IPv6 egress entirely and has no setting that opens it. The reason lies in how the default `egress.mode: publicInternet` protects the cluster: it allows outbound IPv4 traffic except a list of private ranges such as 10/8 and 192.168/16. A cluster's IPv6 ranges are usually global addresses, which no fixed except list can name.

Her agent's commands can reach the public IPv4 internet in that mode, so the test data needs to be available at a public IPv4 address.